A trainee lawyer typed "look into this indemnification issue" and got loose paragraphs that his supervisor couldn't use. He wants wording that produces a proper memo.

With his working folder selected in Claude Cowork and the CoCounsel Legal (Thomson Reuters) connector added, he can use the recommended prompt for a legal research memo:

```
Research this question. Surface the relevant case law and regulatory guidance via Thomson Reuters and draft a research memo: question presented, short answer, the discussion grouped by authority, and a list of open issues. Cite every proposition to the source you relied on.
```

The prompt names where to search, sets out the four parts of the memo and requires a citation for each proposition. The question and facts come from the working folder, which holds the research request. The prompt works with or without the Litigation Legal plugin.